**Q: Deployed the Cloudflare Containers quickstart from anthropics/claude-quickstarts. Quickest end-to-end test?**

Create a session and tail the logs from the `cloudflare-containers` directory. The agent and environment IDs come from `claude-lock.json`, the lockfile that `ant apply .` wrote, where each resource is keyed by the file that declares it:

```sh
lock=../webhook-demo/claude-lock.json
agent=$(jq -r '.resources["./agents/webhook-demo.md"].id' "$lock")
environment=$(jq -r '.resources["./environments/webhook-demo.yaml"].id' "$lock")
ant beta:sessions create --agent "$agent" --environment-id "$environment" \
  --initial-event '{type: user.message, content: [{type: text, text: "Which tools do you have? Try each one."}]}'
npx wrangler tail
```

The initial event is a `user.message` asking the agent to try each of its tools. In the `npx wrangler tail` output, expect `[webhook] polled work=...` first, followed by the container's own JSON log.